**Q: Which planning materials am I meant to keep coming back to after finishing the scientific-problem-selection skill, and when?**

Skill 8 (Integration and Synthesis) of that skill, part of the Bio-Research plugin, groups four items as Living Documents, and each has its own trigger. The decision tree gets updated regularly. The risk assessment is on a quarterly review schedule. You consult the adversity playbook when a crisis hits, and you revisit the parameter strategy if you get stuck. Together these make up the third document in the Complete Project Package that Skill 8 produces.